Shorter waits during long, unattended runs come from output generation that Anthropic measured at more than 30% faster than Claude Opus 5. The speed gain is a time benefit only, since it neither lowers token use nor improves how often input is read from cache. Anthropic reported this figure for Claude Opus 5.5.